**`limit`, `fields` and `date_range` on list tools for Claude**

`limit`, `fields` and `date_range` are parameters worth adding to any list tool that a developer defines for Claude, so that a call can return a narrower slice instead of the full listing. They follow the same design rule as narrow accessors, which fetch one item instead of dumping everything:

```
get_policy(claim_id)    # preferred
get_all_policies()      # broad data dump
```

Both habits keep tool results small, which limits the input tokens those results add to the context in a Claude API application.